**Creating and assigning work in Zoho Projects through an AI assistant**

Adding a task, updating a milestone, assigning work or managing time entries in Zoho Projects changes data rather than just reading it. An AI assistant can carry out these actions on projects, tasks, milestones and time entries, provided the required permissions have been granted. The Claude marketplace listing that makes this claim belongs to the Zoho Projects MCP connector, where MCP means Model Context Protocol.